Claim checkers in Anthropic's Clinical Trial Forecast skill are never shown the report, and they verify claims using public sources. They therefore need a version of each assertion that can be understood by itself and that carries nothing confidential out of the project. Names and numbers for the trial, the drug and all public facts must stay exact in that version. The claim-extraction prompt has Claude write it, for each claim, in two fields named `public_claim` and `public_context`.